**Q: I saw "concierge mobile sessions" among the Zoom plugin's iOS Video SDK scenarios. That's mostly about branded consultation rooms, right?**

Yes, and it has a second half. In the `video-sdk` skill of the partner-built Zoom plugin for Claude, found in Anthropic's knowledge-work-plugins repository, concierge mobile sessions are described as branded iOS consultation rooms with role-based controls, meaning controls that depend on a participant's role. The scenario also calls for "Tight UX around reconnect and network transitions," so the user experience while reconnecting or moving between networks is part of the design. Concierge mobile sessions come first among the five use cases on the plugin's iOS High-Level Scenarios page.